**The runner reconnects, so why must my loop reconnect as well?**

Automatic reconnection in the SDK covers only the runner itself. In a Python client for Claude Managed Agents, the developer's event loop reads the session's events too, and the runner's task is cancelled the moment that loop hands back control. A loop that treats a dropped stream as the finish would shut down custom tool execution while the agent is still working. Keeping the loop reconnecting until the turn has ended is therefore a condition for using the session tool runner, `client.beta.sessions.events.tool_runner`, as a task beside a function such as `follow_session`.